An assistant to a theater's artistic director wants a backlog of email sorted by urgency. The trouble is that a plain-looking note from one particular agent matters more than a dozen messages marked urgent.

Anthropic's Claude Cowork product guide advises giving Claude Cowork a quick rundown of the people and projects that matter before inbox triage begins. Its sample line is "anything from the board or referencing a sales pipeline dashboard should escalate to me first." The guide says such a line helps sort signal from noise far more accurately than category rules alone.

Without that context, according to the guide, Claude has to guess at importance from sender domains and subject lines. That works for obvious cases but misses the nuance. The assistant therefore opens her request by naming the agent and the production currently being cast.